Regular expressions for invoice totals have worn out Wei, who automates a contractor's inbox. Each supplier formats amounts differently, and a new pattern is needed almost weekly.

The Finance Email Tracker, an example listener in the UI State and Components Specification for the email-agent demo (anthropics/claude-agent-sdk-demos), has a model do the classifying. A listener is a TypeScript script that handles events such as received mail. It calls `context.callAgent` with three options: `prompt`, `schema` and `model: "haiku"`.

```typescript
const classification = await context.callAgent({
  prompt: `Analyze this email and extract financial information:
Subject: ${email.subject}
From: ${email.from}
Body: ${email.bodyText?.substring(0, 1000)}`,
  schema, // JSON schema object describing the fields
  model: "haiku"
}) as FinancialClassification;
```

The prompt, shortened here, carries the subject, the sender and only the first 1000 characters of the body, so a total further down is never sent. The result is cast to the `FinancialClassification` interface, which gives Wei typed fields.